# Troubleshooting: a Claude Code subagent stopped on an API error

**Symptom.** A subagent in Claude Code, a worker that handles a delegated task in its own context window, ends before finishing. The cause is an API error such as a usage limit, a rate limit, an overload, or a repeated server error.

**What Claude receives.** The subagent reports the failure back to Claude, and the form depends on where it ran.

- *Foreground subagent with text already written.* A foreground subagent blocks the main conversation until it completes. If a rate limit, overload, or server error interrupts it after it produced text, the Agent tool hands back that partial text, with a note that the subagent was cut off and didn't finish its task.
- *Foreground subagent with no text.* If it produced nothing, or only made tool calls, it fails with `Agent terminated early due to an API error`, and the error detail follows.
- *Background subagent.* A background subagent runs concurrently while you keep working. It is marked failed, and when it ends, Claude gets a message naming the API error and containing the subagent's last output.

**Fix.** Wait until the underlying API error clears, then ask Claude either to retry the task or to resume the subagent.

**Prevention.** Configure a fallback model chain. When a subagent hits a failure that the chain covers, for instance its model being unavailable, Claude Code moves it to the first model in the chain that accepts the request, and the work continues. You can recognize such a run because its report begins with this line:

```text
⚠ This agent switched to <model> because its earlier model could not be used.
```

The switch happens only for failures the chain covers.